An MCP server that serves public data can be submitted to the Claude connector directory without authentication, with any API keys for upstream services held by the server itself. Once that endpoint is public, guidance on rate limits and IP tiering is found in the reference file `abuse-protection.md`. Both points appear in `directory-checklist.md` of the `mcp-server-dev` plugin's `build-mcp-app` skill, where this authless option is written as `none`.